Subscribers to a wine club email their questions, and an automated reply goes back once Claude (`claude-opus-5-6`) has looked up stock and pairings through tools. The developer's first draft appends every response to a list and sends the last entry, discarding the rest.

Claude Platform's SDK tool runner, a beta helper that runs tools and manages the request/response cycle, can hand over the final message directly when the intermediate ones aren't needed. Each language has its own spelling:

| SDK | Call |
|---|---|
| Python | `runner.until_done()` |
| TypeScript | `await runner` |
| C# | `runner.RunUntilDoneAsync()` |
| Go | `runner.RunToCompletion(ctx)` |
| PHP | `$runner->runUntilDone()` |

In the wine club's Python service, the list and the loop shrink to one line, `final_message = runner.until_done()`. Java and Ruby work differently: Java has no such shortcut, and Ruby's `run_until_finished` returns all messages.